The CLAUDE.md Management Plugin, located at `plugins/claude-md-management` in Anthropic's `claude-plugins-official` GitHub repository, lists Isabella He of Anthropic as its author. The plugin maintains and improves CLAUDE.md files through two tools: the `claude-md-improver` skill, which audits the files against the codebase, and the `/revise-claude-md` command, which captures session learnings.